A network technician at a manufacturer maintains two lists for Zoom audio: the company's own internal phone numbers and the countries it can dial out to. He wants a script that keeps both current and needs the permission for each step.

The partner-built Zoom plugin for Claude covers this in `granular-scopes.md`, which lists granular OAuth scopes (permission strings) per endpoint. In its SIP Connected Audio table, internal numbers have four operations and internal call-out countries have three:

```
sip_connected_audio:read:internal_numbers      list
sip_connected_audio:write:internal_numbers     add
sip_connected_audio:update:internal_numbers    update
sip_connected_audio:delete:internal_numbers    delete
sip_connected_audio:read:callout_countries     list
sip_connected_audio:write:callout_countries    add
sip_connected_audio:delete:callout_countries   delete
```

Each is completed with `:admin` or `:master`, for instance `sip_connected_audio:write:callout_countries:admin`. The table shows an update endpoint for internal numbers but none for call-out countries.